Need to look up the identifier of the workspace you made at the AWS Console's prompt after finishing organization setup? Open the Claude Platform on AWS service page in the AWS Console and go to **Workspaces**, or check the Claude Console instead. You can recognize the value by its form, a fixed prefix with alphanumeric characters following it. That prefix, which marks a Claude Platform on AWS workspace ID, is `wrkspc_`.